**`terminalSequence` in Claude Code hook output**

`terminalSequence` was a field added to the JSON output of hooks in Claude Code 2.1.141 (May 13, 2026). Through it, a hook could emit three kinds of signals: desktop notifications, window titles, and bells. The hook did not need a controlling terminal in order to produce any of them.